# Decision guide: timeouts for Claude Code hooks

Claude Code limits how long a hook may run, and a hook's `timeout` field changes its limit. Two questions settle whether a change is needed.

## Is the default long enough?

| Hook type | Default |
| :- | :- |
| Command, HTTP, MCP tool | 600 seconds |
| Prompt | 30 seconds |
| Agent | 60 seconds |

Several events set a default of their own:

| Event | Default |
| :- | :- |
| `UserPromptSubmit`, `Interrupt`, `PreModelSwitch`, `PostModelSwitch` | 30 seconds |
| `MessageDisplay` | 10 seconds |
| `SessionEnd` | 1.5 seconds, shared among the hooks |

## What should happen when time runs out?

Claude Code cancels a command, HTTP or MCP tool hook that reaches its limit and throws away its output. A command hook running in the background with `async: true` is the exception. What follows depends on the event:

- **Most events:** the timed-out hook gives no decision.
- **`PreModelSwitch`:** cancellation at the timeout blocks the model switch.
- **`PreToolUse` with a `command`, `http` or `mcp_tool` hook:** the tool call is not blocked and moves on to the normal permission flow, apart from hooks whose failure blocks the action.
- **`PreToolUse` with an Agent SDK callback hook:** exceeding the timeout blocks the call.

If a slow `PreToolUse` check must never let a call slip by, do not rely on the stall itself as a gate. Set `onFailure: "block"` on the hook, which requires Claude Code v2.1.295 or later (v2.1.328 or later for `mcp_tool` hooks). Users of Code Mode should note that `PreToolUse` timeouts work differently there.